**Who is the `regulatory-legal` plugin meant for? And where do I go if it's not my field?**

The preamble shown before the interview in the plugin's `cold-start-interview` skill answers both questions. It says that `regulatory-legal`, one of the plugins in the anthropics/claude-for-legal repository, "is for people who track regulatory developments, assess policy gaps, and manage compliance obligations."

Anyone whose work lies outside that area is pointed to a different command:

```
/legal-builder-hub:related-skills-surfacer
```

The skill has Claude display this short preamble first, before asking whether you want the quick or the full setup.